**Moving Claude Code from Console PAYG to a subscription**

A developer whose Claude Code session is signed in through Claude Console pay-as-you-go (PAYG), but who holds an active Pro, Max, or Ultra plan, can change over to that plan from within the running tool. The command for this switch is `/login`, typed inside Claude Code. On a fresh setup, the route is to have an active individual subscription, install Claude Code, and enter the ordinary Claude account credentials at the login prompt that appears during setup or first use.